The template check is a required step in the breakdown-diagnosis skill of Anthropic's Claude for Manufacturing plugin. It runs every time, before any close-out note is cited. Claude groups every close-out note in the maintenance history by its exact text, then counts the distinct assets and the distinct makes and models each group appears on. The grouped result goes in the figures block, where the skill records its query results. According to the skill, skipping the check is how two runs on the same data cite two different sets of work orders.